An accounting-software team tests its Claude API invoice assistant on 600 cases and suspects some are faulty. Their spreadsheet has a single "bad case?" column, which never says what is wrong.

A per-case LLM auditor, one model call that reviews a single eval case, replaces that column with seven named flags:

- `ambiguous`: two careful experts could reasonably disagree on the correct answer.
- `gold_suspect`: the reference answer looks wrong, incomplete or arguable.
- `answerable_from_memory`: a well-read model could answer without doing the intended work.
- `grader_too_strict`: the grader would reject clearly correct answers.
- `grader_too_lenient`: the grader would accept clearly wrong answers.
- `trivially_cheatable`: a shortcut satisfies the grader without solving the task.
- `other`: anything else that makes the result misleading.

The auditor sees the prompt, reference answer and grader description, and answers yes or no on each flag.